Charge disputes, ride experiences and other rider issues that once needed a human to investigate became work for Claude in the second stage of Lyft's deployment. The first stage covered drivers, whose onboarding combines policies that apply across the whole platform with requirements specific to each region. Only after beginning with driver support did Lyft extend its Claude-based assistant to riders.